**Q: I'm pulling my history from Claude for Government Web into Claude Desktop, and it stops with "Your export exceeds the import size limit." Am I stuck?**

Not yet. The message means you have more data than the import can bring over, and the first fix is on your side. Update Claude Desktop to version 4.29.0 or later, restart it, and run the import from Claude for Government Web (the web app) again. If you can't update the app yourself, ask your IT administrator to do it.

If the same size limit message appears after the update, contact your administrator. Your administrator can ask Anthropic for help with an export that is still too large for the import.